Before wiring anything up, the developer of a parking garage monitor wants to sketch who does what when Claude checks occupancy on many levels with one script and the garage's own sensor tool.

Programmatic tool calling on Claude Platform follows this sequence on a supported model such as `claude-sonnet-5-6`, with code execution version `code_execution_20260120` or later:

1. Claude writes Python that calls the tool as a function. The code may hold several calls, along with preprocessing and post-processing logic.
2. The code runs in a sandboxed container through code execution.
3. At a tool call, execution pauses and the API returns a `tool_use` block.
4. The garage's backend supplies the result and execution resumes.
5. When all code execution has finished, Claude receives the final output and carries on with the task.

The backend's job is step 4: answering each `tool_use` block.